Regenerating a whole answer after a refusal means paying for output that already exists. If the refused Claude request left a partial response, sending it back lets the second model produce just the remainder, with no second charge for server tools that completed earlier. The trade-off is that the returned text is charged as normal input on the retry. Continuing in this way, where possible, is a recommended spend control for fallback credit, the beta enabled on Claude Platform by `fallback-credit-2026-07-01`.